# Helpdesk reply: "My Bundle update is too big, and my new plugin is rejected"

Hi Tomás,

Your three Claude Tag API failures (the API is in beta, for Claude Enterprise organizations) each returned `400`, and each has its own cause.

**Your repository list.** You added one entry and sent 1,040 in total, which produced `repository_limit_exceeded`. A repository list that gains an entry in an update can contain no more than 1000 entries. The message also offers a shortcut: `owner/*` in `repositories` grants a whole GitHub organization. Since `repositories` is the write access list, decide whether you want that scope first. The same code has a second wording:

```text
the bundle would hold access in more GitHub accounts, or to more repositories in one, than a bundle can
```

That version concerns how many GitHub accounts the Bundle reaches, or how many repositories within one account, rather than the entry count. In both cases, send a list that fits the limits.

**Your plugin list.** `plugin_limit_exceeded` appeared because the request added a plugin while `plugin_ids` held 212 distinct IDs. Cut it to 200 or fewer.

**The plugin you had just uploaded.** After trimming, you saw `plugin_not_available`:

```text
plugin_ids: names a Plugin that is not available to the organization
```

The rejected IDs are in `error.details.plugin_ids`. You uploaded that plugin moments before the request, so wait for its content scan to finish and then retry. For any ID that wasn't freshly uploaded, check it against the conditions for adding plugins.

One more thing may come up as you rebuild the repository list. If you get `repository_renamed`, one added entry is a repository's former name, and `error.details.current_names` gives the entry to send in its place.

Regards,
Platform support